**Q: How does the On-Call Kit test that its drafted playbooks are any good? What's the pass mark?**

A: Testing happens in Phase 3 (Validate) of Anthropic's On-Call Kit setup (anthropics/oncall-kit). It replays 5–10 held-out past incidents, called holdouts, against the drafted playbooks. These incidents are reserved during the earlier Mine phase and never used for drafting, which keeps the test blind. Each replay is graded ✅, ⚠️, ❌ or 🚫 in a fresh context, and the output is a grading table. Passing the gate takes two things: at least 70% of the grades are ✅ or ⚠️ combined, and zero are 🚫, the mark for a harmful answer. If either condition fails, setup returns to Mine.